**Q: Does the initiating-coverage skill always weight DCF 50%, comps 40% and precedent deals 10%?**

No. Those weights are only an example in the skill's Task 5 (Report Assembly) reference, part of the equity-research plugin in Anthropic's anthropics/financial-services repository. Valuation Reconciliation has to explain the rationale for how the methods are weighted, show the weighted average calculation, give a low/base/high valuation range and state the final price target.

Precedent Transactions is itself conditional and appears only if applicable. When included, it covers transaction relevance, a control premium analysis and a precedent transactions value per share.